**`claude mcp list` as a connection check**

`claude mcp list` checks whether your MCP servers connect to Claude Code. It tries each server and prints a status: `✔ Connected` when the server started and is ready to use, or `✘ Failed to connect` when it didn't start.

```bash
claude mcp list
```

The check matters because Claude Code saves only the command that starts a server, and that command has to work wherever Claude Code runs it. At user scope, which covers all your projects, it must work from any folder.